**`direct_prompt` becomes `prompt`**

`direct_prompt` is a beta-era input of the Claude Code GitHub Action. When a workflow moves from `anthropics/claude-code-action@beta` to `@v1`, replace it with `prompt`. In v1, `prompt` holds instructions for Claude as plain text or a skill invocation, and when it is omitted Claude responds to the trigger phrase (`@claude` by default) instead.

```yaml
# beta
direct_prompt: "Summarize this pull request"
# v1
prompt: "Summarize this pull request"
```